An organization plugin's hooks, sub-agents and MCP servers can end up running on members' own computers. This happens when a Claude Team or Enterprise owner pre-installs the plugin with "Installed by default" or "Required," because either setting installs it in Claude Code for anyone signed in with their Claude account. Since users have no way to disable a required plugin in Claude Code, check what its hooks do before selecting "Required."